# Decision Guide: Which Way to Install the Scientific Problem Selection Skill

The Scientific Problem Selection skill, a workflow that helps scientists and engineers choose research problems, is available in two products. Claude.ai takes it as an uploaded ZIP file, and Claude Code installs it through plugin commands. Within Claude.ai the steps differ by role, which gives three routes in total.

| Who you are | Product | Method |
|---|---|---|
| Organization Owner on Team or Enterprise | Claude.ai | ZIP upload in the organization's skills and plugins |
| Individual Claude user | Claude.ai | ZIP upload in skills |
| Claude Code user | Claude Code | Two `/plugin` commands |

## You own a Team or Enterprise organization

Choose the organization route to provide the skill to your organization. Download the scientific-problem-selection ZIP, open your organization's skills and plugins, select the add button at the top, and upload the zip file. The switches for skills and code execution in Organization settings must both be on.

## You want the skill for yourself in Claude.ai

Take the individual route. After downloading the scientific-problem-selection ZIP file, open skills in Claude and select Add. Choose the upload option and then pick the zip file. If skills or Add are not visible, search Settings for "Code execution" and make sure it is on, or contact your team admin if you are on a Team or Enterprise plan.

## You work in Claude Code

Run these commands in order:

```
/plugin marketplace add anthropics/life-sciences
/plugin install scientific-problem-selection@life-sciences
```

The first command adds the `anthropics/life-sciences` plugin marketplace. The second installs the scientific-problem-selection skill from it.